**Docker: tier 1 for hosting a Claude Agent SDK agent**

Docker is the first of three hosting tiers in the Claude Cookbook's guide to hosting a Python Claude Agent SDK agent (May 22, 2026). At this tier the agent's container runs on your own machine or on a single VM. It fits the development loop, internal tools and single-tenant use. The other two tiers, Modal and Kubernetes, run the identical container image and HTTP interface, so starting on Docker does not lock the agent in.